# True or false: what Anthropic keeps when you call the Claude API

**"Prompts and outputs are kept by default."** False. Conversation content, meaning your prompts and Claude's outputs, is not retained by default on the Claude API.

**"That default applies to every model."** False. The models that Anthropic designates as Covered Models are the exception. They require 30-day retention unless your organization qualifies to use them with zero data retention (ZDR).

**"A feature that needs no storage is guaranteed to be ZDR eligible."** False. A feature that does not have to store customer prompts or responses might be eligible for ZDR, which is a weaker statement than a guarantee.

**"Some features have to store data."** True. APIs and features differ in their storage needs. When storage is unavoidable, Anthropic aims for the smallest retention footprint possible and holds only what the feature technically needs in order to work.

**"Once data is stored for a feature, Anthropic may train models on it."** False, unless you agree to it. Retained data is never used for model training without your express permission.

**"One time limit covers all retained feature data."** False. Anthropic purges retained data on the shortest practical time to live (TTL), the period after which stored data is removed. It also aims to give customers control over how long data stays. To learn what a given feature holds, and for how long where a specific TTL applies, read that feature's documentation page.